`IP validation failed` is not a reason to disable IP validation in the proxy of an MCP tunnel in Claude Enterprise. Keep the validation on. Look up what the MCP server's hostname resolves to, and decide whether that address is legitimate. Only if it is, allow another address range. After you edit the setting, apply the change.